Whoever files a document in court controls its text, and could plant prompts, URLs or instructions meant for an agent that reads it. Being a public record does not make a filing safe input. To contain that risk, one docket-monitoring design separates its work into three isolated tiers named `docket-reader`, `deadline-mapper` / Orchestrator and `tracker-writer`. This is the security model of the `docket-watcher` managed-agent template in Anthropic's anthropics/claude-for-legal repository.